A platform engineer named Hannah is writing a thin HTTP wrapper in her company's gateway. For the call that reads back a stored customer record from Anthropic, she has to decide which request headers the wrapper should let callers pass through, and whether any of them must always be present.

That call is Get User Profile (`GET /v1/user_profiles/{user_profile_id}`), a beta endpoint of the Claude API that returns the record of an entity the platform serves. It lists three headers, and all three are optional:

- `anthropic-version`, a string, with `2026-10-21` as an example value
- `anthropic-beta`, an array of `AnthropicBeta` values
- `anthropic-workspace-id`, a string

Hannah therefore models the first and third as optional strings and the second as an optional list in her wrapper's request type.